**Q: I'm new to this topic and came across a line about AI tools like Claude helping to "reimagine learning." Who said it, and which students was it about?**

The speaker was Madhav Chavan, co-founder of Pratham International, quoted in Anthropic's customer story on Pratham. His full sentence was: "AI tools like Claude give us a way to reimagine learning for students who do not have access to advanced educational resources."

The students he had in mind, then, are those who lack advanced educational resources. Pratham is an education nonprofit founded in India, and the story in which Chavan was quoted covers its Anytime Testing Machine, a Claude-powered system that grades practice assessments and gives students personalized feedback.